**Reading a single allow or block entry of a Claude Tag Bundle**

An organization sometimes needs to look at just one of the entries through which a Claude Tag Bundle allows or blocks hosts, without listing all of them. Each such entry is called a Bundle Domain. To fetch one, send a `GET` request that names the Bundle by `bundle_id` and the entry by `domain_id`:

```
GET /v1/organizations/claude_tag/bundles/{bundle_id}/domains/{domain_id}
```

In Anthropic's beta Organization API this operation is named Get Bundle Domain. List Bundle Domains is the separate operation that lists the hosts a Bundle allows or blocks.